**Block requests that mint new credentials** is a setting on a Google Cloud connection in Claude Tag's federated agent access. It is on by default and refuses requests to Google's credential-minting and credential-delivering endpoints on a best-effort basis. It doesn't check which tool Claude calls at a Model Context Protocol (MCP) endpoint, which some Google APIs serve, such as `https://bigquery.googleapis.com/mcp`. Unless the setting refuses that whole service, Claude can call the tools that IAM allows at the endpoint, including tools that create or read credentials or run commands.